`default_config` is an optional field on the `mcp_toolset` entry used by the Claude API's MCP connector (beta), where the entry references a remote MCP server. It sets defaults for all of that server's tools; the value `{"enabled": false}` gives allowlist mode. A second optional field, `configs`, holds per-tool overrides keyed by tool name.

```json
{
  "type": "mcp_toolset",
  "mcp_server_name": "example-mcp",
  "default_config": {"enabled": false}
}
```